/design-handoff and /research-synthesis are two skills included in the Design plugin for Claude Cowork. The /design-handoff skill generates developer handoff specs from a design. The /research-synthesis skill synthesizes user research into themes, insights and recommendations. The plugin's research and structuring skills come already shaped to the section order that most design reviews expect.